Giving an agent context on the latest research papers is the stated aim of one listing in the Claude marketplace. The means it describes is a set of fast retrieval tools, supporting both keyword search and embedding search, that reach across the arXiv corpus and its millions of papers. These claims come from the marketplace page for alphaXiv.